**Which session metadata can be missing (Python Agent SDK)**

Code that shows past agent sessions has to know which values may come back as `None`. In the Python Agent SDK, a session's unique identifier, display title and last-modified time are plain values, found in `session_id`, `summary` and `last_modified`. File size, custom title, first prompt, Git branch, working directory, tag and creation time are optional, held in `file_size`, `custom_title`, `first_prompt`, `git_branch`, `cwd`, `tag` and `created_at`. The type that carries all of these is `SDKSessionInfo`, the element type of the list from `list_sessions()`.

```python
from claude_agent_sdk import list_sessions

for session in list_sessions(limit=3):
    if session.git_branch is not None:
        print(session.summary, session.git_branch)
```